**How many at once versus how many per second**

Nadia's backend team asks her to test their Model Context Protocol (MCP) server with "plenty of overlap, but only 40 new requests a second". Those are two separate limits, and she needs a control for each.

MCP Inspector load testing has both. `--load-concurrency <n>` sets the most calls in flight at once, and its default is `10`. `--load-rate <n>` starts at most that many calls per second. The rate is a total across all workers, the starts are spaced evenly, and the default is unlimited.

```bash
mcp-inspector --cli <server> --method tools/call --tool-name search \
  --tool-arg query=mcp --load --load-concurrency 20 --load-rate 40
```

This run never has more than 20 calls outstanding and never starts more than 40 in a second. Both flags require `--load`.